**Last night's backup ran at 02:00 and we paused an agent at 09:00. If we restore that backup on our self-hosted Claude Managed Agents server, what state is the agent in?**

Your 09:00 pause won't be there. A database restore loses any pause request that is newer than the backup, so this agent can work again once the restore is done. The same goes for a forced stop made after the backup was taken.

Before restoring, write down every pause and forced stop issued since 02:00, since those are the ones the restore discards, and plan how to keep those agents from working afterward.